The `operator` key in a hookify rule condition sets how the condition's `pattern` is matched against its `field`. Anthropic's hookify plugin supports six operators. `regex_match` performs regex pattern matching, `contains` is a substring check, and `equals` demands an exact match. `not_contains` requires that the substring is not present. `starts_with` checks a prefix and `ends_with` checks a suffix.

```yaml
  - field: new_text
    operator: contains
    pattern: API_KEY
```